**Q: We just installed the `ip-legal` plugin from anthropics/claude-for-legal. I assume `/ip-legal:oss-review` works right away with no setup?**

Not quite. The `oss-review` skill tells Claude to begin by loading the practice profile, the file that records how your team works, at `~/.claude/plugins/config/claude-for-legal/ip-legal/CLAUDE.md`. If that file still holds placeholders, Claude is instructed to stop and prompt: "Run `/ip-legal:cold-start-interview` first — I need to learn your practice profile (and OSS policy, if any) before I can review." Should the profile point to an uploaded OSS (open source software) policy, Claude reads that too. The skill treats the policy as the source of truth for which licenses the team accepts, which need review, and which are banned.